A developer who wants to see how Claude condenses and synthesizes material drawn from several sources can work through one folder of Anthropic's claude-cookbooks repository on GitHub. The lesson itself is a notebook named `guide.ipynb`. Files used for examples and testing sit beside it in `data/`, and scripts for evaluating results with Promptfoo sit in `evaluation/`. The folder containing all three is `capabilities/summarization`.